**`mcp_servers` versus the SDK's MCP helpers**

`mcp_servers` is a Claude API parameter that lets Claude connect directly to remote Model Context Protocol (MCP) servers. It suits servers that are accessible via URL when tool support is all that is needed.

The MCP helpers in the Anthropic Python SDK (`anthropic.lib.tools.mcp`, installed with `pip install anthropic[mcp]` on Python 3.10+) cover the other cases: local MCP servers, MCP prompts, MCP resources, or a need for more control over the MCP connection.